Personal API keys found in a Claude Console organization may be left over from Claude Desktop on 3P, and updating the app neither removes them nor stops their use. An updated device goes on using its old key until an administrator revokes it in Claude Console or sets `enforceConsoleSignInOrgList` to `true`, or until the user signs out. Signing in after that produces no new key. These keys came from Claude Console sign-in on Claude Desktop versions older than 3.1623.0, which created one when a user signed in.